**`marketplace-path` and `base-ref` in scan-plugins**

`marketplace-path` and `base-ref` are two inputs of the `scan-plugins` action in the anthropics/claude-plugins-community repository. `marketplace-path` defaults to `.claude-plugin/marketplace.json`. `base-ref` defaults to the PR base, the push `before` commit, or `origin/main`. The action picks its targets by finding the external marketplace entries that changed compared with `base-ref`, unless `scan-all-external` is set to `true`.